A platform engineer named Tomasz is reviewing a colleague's change to the Anthropic Terraform provider. He wonders how an automated job could tell whether the new code treats existing user configurations differently from the old code.

The answer in the anthropics/terraform-provider-anthropic repository is tfcompat, the breaking-change check in `tools/tfcompat/`. It works by comparison. First it builds the provider twice: once from the base, meaning the branch that the change targets, and once from the head, meaning the code with the change in it. Then it runs Terraform's validate and plan on the same configurations under both builds. Because the configurations are identical and the provider build differs, the two sets of results show what the head rejects, replaces, or changes that the base did not.